# Saving a compacted conversation to disk and resuming it in Python

A writing assistant stores each project's chat as JSON so that users can return days later. To keep the files and requests small, it uses on-demand compaction, a Claude API beta that returns a signed summary block for the messages sent.

```python
import json
import anthropic

client = anthropic.Anthropic()

def compact_and_save(history, system, path):
    summary = client.beta.messages.create(
        model="claude-opus-5-6",
        max_tokens=16000,
        system=system,
        betas=["compact-2026-09-04"],
        messages=history,
        compaction={"type": "summarize"},
    )
    if summary.stop_reason != "compaction":
        return history
    blocks = [block.to_dict() for block in summary.content]
    history = [{"role": "assistant", "content": blocks}]
    with open(path, "w") as f:
        json.dump(history, f)
    return history
```

The stop reason is tested before anything touches the block. When no summary came back, the function returns the history it was given, and the caller tries again after the next turn. On success the list is overwritten, never extended.

What lands on disk has to match what the API returned: `type: "compaction"`, the `content` summary and the `signature`. Serialization can break this. Code that calls `client.messages` and converts blocks with a bare `model_dump()` gains `citations: null` and `text: null` on the block, which the API refuses. Using `client.beta.messages` avoids the problem, and `to_dict()` or `model_dump(exclude_none=True)` is the safe choice for manual serialization.

On resuming, the app loads the list, appends the new user message and sends it with the `compact-2026-09-04` beta. Each such request contains exactly one block.

When a project grows long again, the same function runs on a history that already opens with a block. The response is a fresh block covering the earlier summary plus all that followed it. Because the function overwrites the file, only the newest block is ever sent.